**Q: We're building on Claude Managed Agents in Go and want to run our own sandboxes and use deployments. What's the lowest SDK version that has both?**

That would be 1.50.0. The Anthropic Go SDK (anthropic-sdk-go) added self-hosted sandboxes for Managed Agents, with sandbox helpers, in version 1.44.0 (2026-05-19). Deployments came later, in version 1.50.0 (2026-06-09), together with environment variable credentials. An earlier release, 1.41.0 (2026-05-06), had already added Managed Agents support for multiagents, outcomes, webhooks and vault validation. If you only needed self-hosted sandboxes, 1.44.0 would be enough, but deployments push the minimum to 1.50.0.